**The first object landed. Can launch start now?**

Launch morning for a museum audio-guide app: the first test object has appeared in the team's bucket, and someone reaches for the switch that sends visitors' questions to the workspace. They should hold on a little longer.

With customer-owned storage in Enterprise Frontier Safeguards (EFS, in beta), confirm that new objects arrive, then wait 10 more minutes, because Anthropic's servers don't all pick up the change at once. Until then, the workspace's Sealed Safety Data might go to Anthropic-managed storage, so send only test requests with no sensitive data.

Claude Platform has one exception. When an existing workspace on Legacy Zero Data Retention (ZDR) gets its first bucket, Anthropic retains no more of its data than on Legacy ZDR until the change takes effect. The museum's workspace was never on Legacy ZDR, so the team waits.